**Deterministic thinking strip in client-side keep-tail compaction**

The thinking strip removes thinking blocks from recent turns that a client retains verbatim after compacting a Claude API conversation. On models with preserved thinking, such as Claude Fable 5.1, where thinking is checked against earlier messages, the strip must be a deterministic function of the stored compacted transcript: every assistant turn older than the compaction boundary goes out without thinking. The same bytes are then sent on every later request and after a restart. A harness that re-derives its transcript from a store still holding the thinking needs a recorded marker to reach the same result.